Does a field such as `max_tokens` move or change form because text now counts as more tokens? It does not. A Claude API request is laid out the same way whichever tokenizer the model uses, and so is the response. The value placed in a token-denominated field may need another look, while the field itself stays where it was. This is how the newer tokenizer in Claude Haiku 5.5, which raises counts by roughly 30 percent over Claude Haiku 4.5 depending on the content, affects an integration.